**Design note: accounting for API-inserted text in async tool conversations**

With async tools on the Claude Messages API, a slow call first gets a running result (a `tool_result` with `status: "running"`) and then one or more late results, which are further `tool_result` blocks for the same call. The API inserts a little text of its own around these. Application code neither produces nor interprets it, but it has effects that a design should allow for.

| Inserted text | Where it goes | Counts as input tokens? |
| --- | --- | --- |
| Short text on results | Running results and late results | Yes |
| Per-line overhead | Each line of output in a late result | Yes, one or two tokens a line |
| Short paragraph (might be added) | System prompt, when the wait tool is in `tools` | No, though it occupies context window |

The wait tool is the entry that Claude calls when it has nothing to do until a result comes. The per-line figure can be estimated directly: a 300-line build log sent as a late result gains roughly 300 to 600 tokens.

The text on results also labels every async call with a short reference. It is meant for Claude alone. It differs from the call's `id`, and the application has no need to send it or extract it, so no code should be built around it.

The reference isn't secret. Claude may repeat it in a response or in its thinking, and whoever can read those, end users included, can see it. For that reason the design must not treat the presence of a reference as evidence that a result is real.